The `test-util` Cargo feature gives the Anthropic Rust SDK (beta) a mock client for your tests. After `cargo add anthropic --features test-util`, you queue responses on a `MockHttpClient` and inspect the requests it recorded:

```rust
use anthropic::{
    transport::mock::MockHttpClient,
    types::messages::{Message, MessageCreateParams, MessageParam, Model},
};

#[tokio::main]
async fn main() -> anthropic::Result<()> {
    let api = MockHttpClient::new();
    api.push_message(Message::mock("Hi!"));

    let params = MessageCreateParams::builder()
        .model(Model::ClaudeOpus5_6)
        .max_tokens(1024)
        .messages([MessageParam::user("Hello, Claude")])
        .build();
    let message = api.client().messages().create(params).await?;

    assert_eq!(message.text(), "Hi!");
    assert_eq!(api.last_request().json()["max_tokens"], 1024);
    Ok(())
}
```